**Integrity checklist for an MCP server that accepts files from Claude**

Use this list before shipping uploads on a connector listed in Claude's Connectors Directory. It covers the experimental extension `io.modelcontextprotocol/files`, where breaking changes are expected. Terms: a *target* is the URL that receives a file, *staging* is the holding location for bytes between Claude's two tool calls, and `requestState` is the server's string that Claude returns on the second call.

- [ ] **Every target has its own randomly named staging place.** The place takes one write and enforces the declared size. Users see no staged file until the second call succeeds.
- [ ] **`requestState` is protected.** Either it is a random ID that looks up contents in storage shared by all instances, or its contents are sealed with authenticated encryption and a key that all instances hold.
- [ ] **Checks run on a file the target can't change.** If the target can still overwrite the staged file, the second call copies it to a staging place that is new for each call and closed to the target, then uses that copy.
- [ ] **Each file is confirmed.** Storage confirms arrival and the size is checked. The bytes are checked when the tool restricts the type, and the digest when the schema requires one. A failure returns `isError: true`, and the tool doesn't run.
- [ ] **Digests are really verified.** The server hashes the bytes or compares a SHA-256 computed by its storage. Client-supplied values and weaker hashes don't count.
- [ ] **Tools that are unsafe to run twice run once.** One atomic write to shared storage marks `requestState` as used until it expires, and a call that loses the race gets `-32602`. For sealed contents, the mark goes on a random ID sealed inside, because another string can decode to identical contents.